# Detaching a Claude Tag Bundle from the command line

To take a Claude Tag Bundle off a Slack channel or workspace from a shell, set `BUNDLE_ID` to the Bundle's ID (prefix `capp_`), `TARGET_ID` to the Bundle Target's ID (prefix `btgt_`, not a Slack ID) and `ANTHROPIC_API_KEY` to an API key, then run:

```bash
curl https://api.anthropic.com/v1/organizations/claude_tag/bundles/$BUNDLE_ID/targets/$TARGET_ID \
    -X DELETE \
    -H 'anthropic-version: 2026-10-21' \
    -H 'anthropic-beta: experimental-claude-tag-2026-10-21' \
    -H "Authorization: Bearer $ANTHROPIC_API_KEY"
```

That command invokes the Claude API's beta Detach Bundle endpoint.